**Validation passed, but installing from my Claude Code marketplace says "Source path does not exist". I thought the validator checked local folders?**

It doesn't catch this case. When a marketplace entry's relative `source` points to a directory that doesn't exist, `claude plugin validate` passes and `claude plugin install` fails with:

```
Source path does not exist: <path>
```

The `<path>` in the message is the absolute location Claude Code checked, so compare it with where the plugin's files really are. Relative paths in `marketplace.json` start at the marketplace root, the directory that contains `.claude-plugin/`. For a plugin copied to `my-marketplace/plugins/my-first-plugin`, the correct `source` is `"./plugins/my-first-plugin"`. A path containing `..` behaves differently: validation reports that one as invalid.